**Q: Each session gets its own container in the claude-quickstarts Cloudflare Containers demo, so sessions are walled off from one another, aren't they?**

They are not. The command inside each container, `ant beta:worker run`, has no per-session credential, so the Cloudflare Worker passes the environment key into every container. The agent runs arbitrary bash, which lets it read that key, and the key can claim the work of any session in the self-hosted environment. The containers in this variant protect Cloudflare's hosts; they do not protect sessions from each other. Use the `cloudflare-containers/` variant only when every session in the environment trusts every other session.